**Q: Any Claude Agent SDK example for finding memory bugs in C code?**

Recipe 06 of the Claude Agent SDK cookbook in anthropics/claude-cookbooks, "The Vulnerability Detection Agent", does this. It builds a vulnerability-discovery agent that threat-models a C target, hunts for memory-safety bugs, and triages its findings into a report that a reviewer can act on. The agentic find loop relies on the built-in `Read`, `Grep` and `Glob` file tools instead of hand-rolled file access. Open `06_The_vulnerability_detection_agent.ipynb` for the notebook and `vulnerability_detection_agent/` for the companion code.